**Why a co-author can still approve under Claude Approvals**

A colleague who appears only in a `Co-authored-by` line may approve a pull request even when the Claude Approvals rule excludes authors. So may someone whose agent, working under a different account, wrote the commits, pushed them, and opened the pull request. The exclusion reaches only known authors: accounts that GitHub records as the writer or pusher of a commit, or as the opener of the pull request. Fork pull requests add a gap, since Approvals can miss the pusher there. The policy item with this scope is `"!pr/authors"`.